**Linked billing (beta)**

Linked billing is a Claude Platform feature that lets an app's customers pay for the Claude usage in that app through their own Claude organization. It launched in beta on November 17, 2026, with the `user-profiles-billing-2026-10-01` beta header. After a customer links their organization, the developer sets `billing_policy` on each `/v1/messages` or `/v1/chat/completions` request to choose who pays.